Fatima is planning a migration at a large manufacturer on Claude Enterprise: 300 installation settings to write across many Plugins and teams. She wants to know how fast her script may go, given that a colleague's job edits Plugins during the same window.

The Set Plugin Installation Setting endpoint, `POST /v1/organizations/plugins/{plugin_id}/installation_settings/{target}`, is limited to 60 requests per minute per organization. That allowance does not belong to this endpoint alone. Every Plugins API request that creates, changes or deletes something draws on the same 60.

With the whole allowance to herself, Fatima's 300 writes would need five minutes. Her colleague's changes count against the same limit, so she either throttles below 60 per minute or agrees on a time when the other job is idle. Within the run, she sends the writes for any one Plugin one at a time.